**How would I write Agent Skill instructions that get Claude to work out a form's layout from page images?**

Use two steps: render the input as images, then have Claude analyze them. Claude's vision capabilities help with layouts and structures, so this approach applies whenever an input can be rendered as images. For a PDF form, the instructions can read:

````markdown
## Form layout analysis

1. Convert PDF to images:
   ```bash
   python scripts/pdf_to_images.py form.pdf
   ```

2. Analyze each page image to identify form fields
3. Claude can see field locations and types visually
````

One caveat applies to this example: you, as the Skill's author, need to write `pdf_to_images.py` yourself. With the pages converted, Claude examines each image to identify the fields, where they are and what type they are.